**Q:** I'm designing our customers table for Claude Platform OAuth linked billing (beta). Which identifiers should I persist when someone links?

**A:** Add two columns. The first holds the user profile ID, which starts with `uprof_`. The user profile is an object you create in your own organization to represent that customer before linking. The second holds the `connection_id`, which starts with `ocon_`. Linking produces this connection, the record tying the customer's Claude organization to your profile for them.

A row might contain `uprof_01HV9Z` and `ocon_01HV9Z`. Store both when you link the customer. Afterward you manage that customer from the Claude Console or from your back end, where these IDs identify the profile and the connection.